Each time a new AI model is announced, a computational geneticist reads the leaderboard numbers and still cannot tell whether it would help with her variant annotation work.

AI Fluency for Scientists, a Claude Academy course in beta, addresses this in its last section, "Set benchmarks for the progress that matters to you." New models appear often, and their public scores reveal little about any one person's work. The course gives her a repeatable way to measure whether AI is improving at the tasks she cares about, in the form of her own five-task benchmark. With it she can tell in minutes whether a new model is better at her work. The section also has her decide in advance what she will do when that happens.